The Console Workbench, found at console.anthropic.com/workbench, gained support for tool use on November 20, 2024. Tool use is the Claude capability of calling tools. With this addition, the Workbench in Anthropic's Console became a place where tool use with Claude was supported. The change shipped on the same day as an update to the Messages API rate limits.